**Which `thinking` type do I need for `block_binding`?**

On the Claude API, acceptance of the `block_binding` object follows the `thinking` type set on the request. For every model that runs the thinking-block check (the verification of replayed thinking blocks against the model and conversation they came from), the type that permits it is `adaptive`.

For a router that moves one conversation between Claude models, this means you don't have to add and remove `block_binding` at each switch. Leave it, along with its beta header, on the request across the switch, and make sure each request carries a `thinking` setting its target model accepts. A `thinking` configuration the model rejects comes back as a validation 400 that names the field.